Replacing a goal that turned out to be the wrong one requires stopping it first, since a Claude Managed Agents (beta) session supports only one outcome, or rubric-graded end result, at a time. After the stop, work on that outcome is paused, a `span.outcome_evaluation_end` event reports a `result` of `interrupted`, and a new outcome can be started. The client triggers all of this by sending `user.interrupt` to the session.